Customers of a form-builder product design their own intake forms, and the product already exports each design as JSON Schema. A new feature will let Claude fill a form from a pasted paragraph. The developer wonders whether the exports need translating, and whether any form a customer draws will work.

No separate schema language is involved. Structured outputs on the Claude API support standard JSON Schema, and JSON outputs take the schema through `output_config.format` so that Claude's response follows it.

The second assumption is unsafe. Support is subject to two kinds of restriction: JSON Schema limitations and complexity limits. A schema can be valid under the standard and still run into one of them. Since these schemas come from customers, the developer compares the exporter's output with both sets of restrictions and tries the largest, most elaborate forms before launch.